**Q: We already restrict Claude Code models with `availableModels` in `managed-settings.json`. If we also set up model access in Claude Enterprise, which one takes priority?**

Neither replaces the other; they work together. In Claude Code CLI and IDE, a member sees a model only when it appears in `availableModels` and is also enabled by that member's Claude Enterprise model access settings (the controls in Organization settings > Models). Removal by either one makes the model unavailable. For example, a model listed in `availableModels` but disabled for the organization can't be used, and the same goes for a model that the organization enables but `availableModels` omits. Managed settings for models don't apply to cloud sessions or Claude Code in Claude Desktop.